`from_pdf_bytes` on `DocumentBlockParam` is how Anthropic's beta Rust SDK for the Claude API accepts a PDF. Its single argument is the file's bytes. You do not base64-encode them first, because the SDK takes care of that step. Images follow a parallel route through `ImageBlockParam::from_bytes`, which additionally takes a media type.

```rust
let pdf = DocumentBlockParam::from_pdf_bytes(bytes);
```